**Briefing: the Braze connector for Claude**

The Claude marketplace carries a connector named Braze at claude.com/marketplace/plugins/braze, where an "Add to Claude" button appears beside its description. The intended users are Braze marketers. According to the listing, they can use the connector with Claude to answer questions, analyze trends, and provide insights.

**Scope.** The connector gives Claude access to Braze tools across 16 categories. The listing names seven of them: campaigns, canvases, catalogs, events, KPIs, templates, and the media library. It covers the rest with the words "and more."

**Write access.** The listing calls the connector's write support limited. Writing covers three things, and each has one listed tool:

- Content blocks are written through `create_content_block`.
- Email templates are written through `create_email_template`.
- Media library asset uploads go through `create_media_library_asset`.

**Matching read tools.** Two of those three writable areas also have a pair of listed read tools. For content blocks, the pair is `get_content_blocks` and `get_content_block_info`. For email templates, the pair is `get_email_templates` and `get_email_template_info`. Both pairs follow one naming pattern: a plural name, and a singular name that ends in `_info`.

Content blocks and email templates therefore appear in the Braze connector on both the read side and the write side. Campaigns, canvases, catalogs, events, and KPIs fall outside the write support that the listing describes.